# Questions about the sign-in step for a Claude connector

These answers are for developers whose remote MCP server uses OAuth and is connected from Claude.

**Is one redirect URI enough?**
No. Claude chooses the redirect URI according to the surface the user connects from. The hosted Claude apps use a single fixed callback URL, while Claude Code uses a loopback redirect to the user's own machine. Your authorization server must accept both.

**Which value do I register for the hosted apps?**
Register exactly this URI, which serves claude.ai on the web, Claude Desktop, Claude mobile, and Cowork:

```text
https://claude.ai/api/mcp/auth_callback
```

**What does my consent screen have to show?**
It must clearly display the hostname of the redirect URI, as the MCP authorization spec requires. If the only registered redirect URIs are loopback addresses, the spec recommends adding a warning, since any local process could bind a port and pose as the client.

**Can an organization skip the consent screen for its users?**
Yes, through auto-connect, also described as Enterprise Managed Auth. The organization connects its users with an identity assertion, signed by its identity provider or by Claude, instead of an interactive OAuth consent step. Your authorization server has to support this.

**Can a customer use its own OAuth client?**
It can in two situations. When a listing asks for credentials entered at connection time, every customer supplies its own client. Separately, an administrator who adds your server as a custom connector can enter one.